**When `/logout` also ends a gateway session on the server**

Signing out of a gateway in Claude Code always finishes on the developer's machine, and it can also ask the gateway to end the session. From v2.1.275 on the developer's machine, `/logout` makes a best-effort request carrying the stored tokens, and a missing reply does not block sign-out. The request is sent only if the gateway's discovery document advertises a `revocation_endpoint` matching the gateway URL in scheme, host and port, which the Claude apps gateway server built into `claude` does not do.